`waypoints/intervention_metadata.json`, the metadata file created by the clinical-trial-protocol skill in Anthropic's anthropics/healthcare GitHub repository, uses seven fields to describe the intervention, which is the device or drug being trialed. The skill's template for them reads:

```json
"intervention_id": "generated-identifier",
"intervention_type": "device" or "drug",
"intervention_name": "User-provided name",
"intervention_description": "User-provided description",
"indication": "User-provided indication/intended use",
"target_population": "User-provided target population",
"special_considerations": "User-provided considerations (if any)",
```

The identifier is generated from the name, the type takes one of two values, and the remaining five fields hold what the user supplied.